**Labeling sessions by name in the status line**

Telling several Claude Code sessions apart is easier when each status line shows a name. A name you assigned through `/rename` or `--name` takes priority; without one, the AI-generated session title is used. Either way, the script finds it in its stdin JSON as `session_name`. A default display name like `my-app-3f` never fills that field, and a session lacking both a custom name and a generated title omits it.

```json
{ "session_name": "my-session" }
```